**Q: We have hundreds of leads in HubSpot. How does lead-triage scan notes for urgency words without hammering the API?**

The lead-triage skill in Anthropic's small-business plugin works in two passes. It first gives every lead a provisional score without the note-keyword signal. It then fetches notes only for the top ~25 leads by provisional score, or for every lead with `num_notes` > 0 when fewer than 25 have notes. One page of notes per lead, most recent first, is enough. It scans those note bodies for urgency keywords and re-scores with +15 where one hits.

For leads beyond the cap, the skill tells Claude to say in the caveats that notes existed but were not fetched, rather than claim they contained nothing.